# Decision guide: remove or keep Claude Code managed settings?

This choice faces a Claude Desktop third-party (3P) organization that wants the Enterprise Admin Console to govern Claude Code in the terminal and in VS Code.

**Why a decision is needed.** A computer's managed settings are the highest-priority source of Claude Code settings. Console settings, which arrive when a developer signs in to the organization, rank below them, and the developer's own settings files rank lowest and can't override the console. A computer with managed settings makes Claude Code disregard the console entirely unless those settings name the organization. A single setting, such as a proxy variable, has this effect.

**Does the computer have them?**

| On the computer | Counts as Claude Code managed settings? |
|---|---|
| `managed-settings.json` file | Yes |
| MDM profile with Claude Code settings, on macOS | Yes |
| Registry policy on Windows | Yes, except under `HKCU` |
| Registry policy under `HKCU` | No. A sign-in replaces its settings, except the retention period (`cleanupPeriodDays`) |
| Configuration profile deployed for Claude Desktop | No |

With no managed settings present, the developer signs in and your console settings apply.

**If it has them, pick one path.**

- **Remove them** when the console can hold everything you need. Move the settings into the console first, and only then remove all of them from the computer. Afterward you deploy no Claude Code settings to that machine.
- **Keep them and name your organization in them** when you depend on a setting that the console can't set, or when you want to require the sign-in. The small managed settings file that requires the sign-in also stops Claude Desktop from working on that computer.